A brand designer is helping a yoga studio with a new app. She cares about colors, fonts and mobile screens, and asks what Claude has available for starting an app and shaping how it looks.

The Bubble MCP, the beta connection that lets Claude build web and native mobile apps on Bubble, comes with named tools. Those for creating apps and their interface include:

- `create_app`
- `check_app_name`
- `create_branch`
- `create_element`
- `create_mobile_view`
- `create_color_token`
- `create_font_token`
- `assign_style`

For her interest in colors, fonts and styling, the relevant names are `create_color_token`, `create_font_token` and `assign_style`, while `create_mobile_view` concerns the mobile side. The designer works by describing the screens she wants to Claude, and what Claude builds stays visible and editable in the Bubble editor.